**A credentials error despite broad access**

An on-call engineer sees a dashboard's Amazon Redshift queries fail with a `ValidationException` that mentions credentials. The role already has `redshift-data:*`, so he cannot see what is missing.

The redshift-api skill reference in Anthropic's claude-tag-plugins repository names the usual cause for the Amazon Redshift Data API: the `redshift-data:*` permission is present, but the credential-retrieval permission is not. That second permission is separate from the Data API actions and depends on how the request connects.

He checks the connection fields in the failing request. With a provisioned cluster and `DbUser`, the role needs `redshift:GetClusterCredentials` (or `GetClusterCredentialsWithIAM`) on the `dbuser:` and `dbname:` resources. With a Serverless `WorkgroupName`, it needs `redshift-serverless:GetCredentials` on the workgroup ARN. With a `SecretArn`, it needs `secretsmanager:GetSecretValue` on the secret ARN. The missing permission is the usual explanation for this error and the first thing to check, though not a certain one.